Jonas is building a helper for the Anthropic Python SDK that depends on a feature still in beta. He considers switching on several betas at once for convenience, and he wonders what becomes of any that the caller requested.

The CLAUDE.md guide in anthropics/anthropic-sdk-python says beta headers are added at the method level. A method for a beta API adds that API's `anthropic-beta` value by default. The value is joined with the caller's `betas`, and the caller's `extra_headers` override it. A helper that uses a feature behind a beta, like the one Jonas is writing, adds the value the same way, merged with the caller's.

His shortcut is ruled out. The guide says not to opt the caller into a beta that the call doesn't need, because a beta changes how the API behaves. He adds only the value his feature requires.